An investment newsletter wants an assistant that answers questions like "compare this quarter's earnings across the top five cloud providers." The developer sees two separate needs in that question: the figures must be current, and someone has to do real arithmetic on them and lay them out in a table.

On Claude Platform, the fit is the research agent pattern, which pairs the web search tool with the code execution tool. Web search finds the sources, and code execution analyzes and synthesizes them. Claude searches for the data, then writes Python to process, tabulate or visualize it. The pairing suits any question that requires both up-to-date information and nontrivial computation over that information. The developer enables it by listing `web_search_20260209` (name `web_search`) and `code_execution_20260521` (name `code_execution`) in the `tools` array of the Claude API request.